**Redacted thinking blocks: the second block kind**

Redacted thinking blocks are one of two kinds of thinking-related block that the Claude API can place in a response when thinking is used. The other kind is the thinking block. Claude Platform treats the pair together, covering their summaries and signatures, their streaming and their return to the API. An application that turns thinking on should recognize both kinds, because either one can show up in what the API returns.